**`IndexNode` in the multi-document agents recipe**

`IndexNode`, from `llama_index.core.schema`, links each document agent to a top-level node in the Claude Cookbook recipe "Multi-document agents" (LlamaIndex, Python, published March 2, 2024). The node's text says to use that index for specific facts about one city and not for analyzing multiple cities:

```python
from llama_index.core.schema import IndexNode

objects = []
for wiki_title in wiki_titles:
    wiki_summary = (
        f"This content contains Wikipedia articles about {wiki_title}. Use"
        " this index if you need to lookup specific facts about"
        f" {wiki_title}.\nDo not use this index if you want to analyze"
        " multiple cities."
    )
    node = IndexNode(text=wiki_summary, index_id=wiki_title, obj=agents[wiki_title])
    objects.append(node)
```